**Answering a crowded thread without copying text between windows**

An in-house lawyer writes responses in a separate chat window, pastes them into Outlook, and then rechecks who is on the recipient list.

With the Claude for Outlook add-in, she tells Claude what she wants to say, and Claude drafts it straight into Outlook's native compose pane, unsent. This works for replies, reply-alls, and forwards. She could ask "Reply to this and agree to the extension, push back on the fee" or "Forward this to Dana with a two-line summary".

Recipients get attention too. Claude chooses between reply and reply-all deliberately, and it warns her before adding anyone who was not on the thread. She clicks Send herself, since the add-in never sends mail.

Claude for Outlook is generally available on Pro, Max, Team, and Enterprise plans and is not available on the Free plan.